Ravi supports a Claude Code deployment that a host application manages on Bedrock. Users report two things: in auto mode a command sometimes seems to run forever, and analytics from their sessions are missing.

Claude Code 2.1.126 changed both behaviors. In auto mode, the spinner now turns red when a permission check stalls. Before, a stalled check looked as though the tool was running, so a red spinner tells Ravi's users the wait is in the permission check.

The second change concerns host-managed deployments, the ones marked by `CLAUDE_CODE_PROVIDER_MANAGED_BY_HOST`. From 2.1.126 they no longer auto-disable analytics on Bedrock, Vertex or Foundry. Ravi's fix for both reports is getting the deployment onto 2.1.126 or a later release.